**Q: Could someone walk me through a sample schema for a strict Claude tool, key by key?**

Here is the `input_schema` of a strict `get_weather` tool for the Claude API, in Python:

```python
"input_schema": {
    "type": "object",
    "properties": {
        "location": {
            "type": "string",
            "description": "The city and state, e.g. San Francisco, CA",
        },
        "unit": {
            "type": "string",
            "enum": ["celsius", "fahrenheit"],
            "description": "The unit of temperature, either 'celsius' or 'fahrenheit'",
        },
    },
    "required": ["location"],
    "additionalProperties": False,
},
```

The top-level type is an object with two string properties. `location` appears in `required`, while `unit` does not. The `enum` restricts `unit` to `"celsius"` or `"fahrenheit"`, and `additionalProperties` is set to `False`. With `"strict": True` on the tool definition, the `input` follows this schema when the stop reason is `tool_use`.